A company that wants to see how its work actually gets done, where the bottlenecks sit and which processes could be improved can draw on what its employees know. Gathering that knowledge through AI-led conversations with staff is what Ontora says it does. Ontora is offered as a connector in the Claude marketplace, where its page (claude.com/marketplace/plugins/ontora) has an Add to Claude link.